**Letting teammates install a beta Zoom Team Chat app**

Only members of the developer's Zoom account can install a beta app, a limit that the Zoom plugin's team-chat setup guide describes as a security restriction. Within that group, sharing works by passing around a link. On the app's Local Test page the developer presses Generate and then Copy, and gives the result to teammates. That link is produced under Authorization URL.